QUOTE_MATCH, NOT_FOUND, SUPPORTS_CLAIM and UNSUPPORTED are the labels for two quote tests in the Claude Cookbook's rubric for Outcomes (Claude Managed Agents, beta). The grader agent first searches the fetched page for the quoted string and marks QUOTE_MATCH if it appears exactly, treating curly and straight quotes as equivalent, or NOT_FOUND otherwise. It then marks SUPPORTS_CLAIM if the passage backs the claim it is cited on, or UNSUPPORTED if the passage is tangential, contradicts the claim, or is just a general statement of fact.